A public endpoint and signature verification are both required when Zoom events are received through webhooks, says the Zoom plugin for Claude in its guide on retrieving meeting details and subscribing to events. Receiving events without exposing any endpoint is also possible. The plugin's comparison lists "No exposed endpoint" as the security property of Zoom WebSockets.